**Q: Suppose I ask the commerce-agents merchant agent why sales fell. What steps is it told to take before offering reasons?**

The `performance-insights` skill in Anthropic's anthropics/commerce-agents repository says to state first what moved, by how much, and against which baseline. Next the agent confirms the movement before explaining it. When a partial period, a gap in the series, or an unusual baseline is the explanation, the agent is to say so and stop.

Otherwise, the next step is to locate the movement. The skill says to query by segment and name the segment that accounts for most of the movement, with its share. For a falling average, it says to tell whether that reflects a lower level or a cheaper mix, when the series show which.